**Troubleshooting: a Claude agent crashes when a tool raises an exception**

*Symptom.* A Python agent built on the Claude API works until a tool fails. A user asks for an all-hands with 15 invitees, the `create_calendar_event` tool raises `ValueError("Too many attendees (max 10)")`, and the program exits with a traceback.

*Cause.* The exception escapes the hand-written loop, so Claude never learns that its call failed.

*Fix.* Catch the exception and report it as a `tool_result`, the block that returns tool output to Claude. In the fragment below, `block` is the `tool_use` block holding Claude's request, `run_tool` is your dispatch function, and `tool_results` is the list that you send back in a user message.

```python
try:
    result = run_tool(block.name, block.input)
    tool_results.append({
        "type": "tool_result",
        "tool_use_id": block.id,
        "content": json.dumps(result),
    })
except Exception as exc:
    tool_results.append({
        "type": "tool_result",
        "tool_use_id": block.id,
        "content": str(exc),
        "is_error": True,
    })
```

A failed result has the same shape as a successful one, with the `is_error` flag added. It still needs a `tool_use_id` equal to the `id` of the call that it answers. Given the flag and the message, Claude can try again with corrected input, ask the user to clarify, or explain the limit. With `claude-opus-5-6`, the expected kind of reply says that the calendar allows only 10 attendees and offers to split the event into two sessions or asks which 10 people to prioritize.

*Alternative.* The SDK's tool runner, called in Python through the beta namespace as `client.beta.messages.tool_runner()`, wraps errors internally. It also formats results and manages the conversation, so this `try`/`except` and the loop around it are no longer yours to write.